An accounts payable lead follows a fixed month-end routine full of internal shorthand. Her team calls certain invoices "holdovers," checks them in a particular order, and expects the results in a specific layout. She keeps a checklist document and re-explains it to Claude each month.

Claude Cowork, where Claude carries out multi-step tasks on a person's files and apps, offers skills and plugins for this. She can build a skill for a recurring process such as the month-end check. She can also install a plugin, customize one, or bundle her skills into a plugin. The purpose is for Claude to know her vocabulary, her steps, and the outputs she expects, which here means the shorthand, the checking order, and the layout. Before relying on the new skill, she should validate it with evals.